Amazon Bedrock is how Cox Communications accesses Claude. Matthew Shorts, who runs Cox's infrastructure organization, picked it because it extended the company's existing footprint and fit its security and observability principles. Cox could thus apply to Claude the tooling and governance it used for other models, including open-weight models it runs on-prem. Shorts said in a June 29, 2026 Claude case study that a strong runtime security requirement lets Cox view all calls in and out and potentially stop one that drifts from standards, such as going off-brand or breaching data-protection rules.